`github_repository` is a resource type that mounts a GitHub repository for an agent's session in Claude Managed Agents (beta header `managed-agents-2026-04-01`). It is listed in the `resources` array of the body sent to `POST /v1/sessions`, at the time the session is created. The object names the repository URL, the mount location, a token and the branch to check out, as in this raw HTTP body:

```json
{
  "agent": { "type": "agent", "id": "agent_abc123", "version": 1 },
  "environment_id": "env_abc123",
  "async_tools": { "type": "enabled" },
  "resources": [
    {
      "type": "github_repository",
      "url": "https://github.com/owner/repo",
      "mount_path": "/workspace/repo",
      "authorization_token": "ghp_...",
      "checkout": { "type": "branch", "name": "feature-branch" }
    }
  ]
}
```